`client.messages.parse()` is the Python SDK method for requesting structured outputs from the Claude API, meaning replies that follow a JSON schema. It takes the schema as a Pydantic `BaseModel` class through its `output_format` parameter. Here the class is `Classification` and the model is `claude-opus-5-6`:

```python
from pydantic import BaseModel

client = Anthropic()

class Classification(BaseModel):
    category: str
    confidence: float
    tags: list[str]
    sentiment: str

feedback_text = "Great product, but the delivery was slow."
response = client.messages.parse(
    model="claude-opus-5-6",
    max_tokens=1024,
    output_format=Classification,
    messages=[{"role": "user", "content": f"Classify this feedback: {feedback_text}"}],
)
```